Long Claude API requests can run into the server's time limit and end in a `timeout_error`. A beta option changes that outcome. With it turned on, a request that hits the limit finishes as a 200 response whose `stop_reason` is `"server_timeout"`, apart from some exceptions. The option is called Resumable Messages, and it is meant for requests that can reach the limit.